The `k12-lesson-plan-creation` skill in Anthropic's k12-teacher-skills repository uses a six-phase structure for grades 6–8 science, a band its science reference titles "Integrated, Quantitative, Formal Argumentation." The phases are Launch Phenomenon (5–10 min), Investigation (20–25 min), Argumentation Discussion (15 min), Claim-Evidence-Reasoning Explanation (10 min), Model Revision (5–10 min) and Formative Check (5 min), in that order.